`DELETE` appears twice among the operations of the Claude Platform Skills API, once for each kind of target.

| Operation | Request | Target |
|---|---|---|
| Delete Skill | `DELETE /v1/skills/{id}` | A skill |
| Delete Version | `DELETE /v1/skills/{id}/versions/{version}` | One version of a skill |

The shorter request needs only the skill ID. The longer one needs the skill ID together with the version to be removed.